Scheduled deployments in Claude Managed Agents, which run an agent on a cron schedule, are meant for recurring work. Anthropic's examples are a nightly data sync, a weekly compliance scan and a daily digest. After a deployment goes live, it can be paused, resumed or archived at any time, and extra runs can be started on demand.